`schemars` and `serde` are the two crates that sit beside `anthropic` for typed structured outputs in the Claude Rust SDK, where Claude's JSON response is returned as a Rust value. `schemars` provides `JsonSchema`, and `serde` provides `Deserialize`. One command adds all three crates and turns on the `anthropic/schemars` and `serde/derive` features:

```
cargo add anthropic schemars serde --features anthropic/schemars,serde/derive
```

The imports then read:

```rust
use schemars::JsonSchema;
use serde::Deserialize;
```